Reading Claude Managed Agents (beta) session events from Python takes a `with` block, a plain synchronous `for` loop and a `match` on each event's type. Where a branch should fire for only some events of a type, add an `if` guard, as in `case "agent.custom_tool_use" if event.evaluated_permission == "allow":`. The object that the `with` statement enters comes from `client.beta.sessions.events.stream`:

```python
with client.beta.sessions.events.stream(session.id) as stream:
    for event in stream:
        match event.type:
            case "workflow_run.status_ended":
                print(f"Run {event.workflow_run_id} ended: {event.result.type}")
```